Teams building a fintech interface, a healthcare app, an enterprise product, a dashboard, or a developer tool with Claude Sonnet 5 should look closely at what comes back from a brief that leaves the visuals unspecified. The result might carry the same look from one request to the next, and that look can suit other kinds of briefs better than these. The cause is the model's default visual style, a house style that Claude Sonnet 5 might adopt on open-ended frontend and design work.